Monday's log at an architecture practice shows two kinds of failure from the job that labels Claude projects by studio and building type. Both have status `400`, and the developer on duty assumes that they share a cause.

They don't, and `error.details.error_code` separates them. The job uses project tags in the Admin API (beta, header `ce-project-tags-2026-10-09`), where each tag pairs a tag key with a value.

- `invalid_tag_value` points to the value. It breaks one of the rules for tag values, and the remedy is to send a value that follows those rules.
- `tag_key_archived` points to the key. The tag key itself is archived, so editing the value misses the cause.

Neither error says which tag triggered it. When a request carries both the studio tag and the building tag, sending them one at a time reveals the culprit, although each accepted request takes effect.